"Why won't it accept my key?" asks a consultant who is connecting a client's private MCP servers to Anthropic through Terraform. She tried an API key, then signed in from the command line with `ant auth login`, and neither worked.

She is managing `anthropic_beta_tunnel`, the Anthropic Terraform provider's resource for an MCP tunnel, which lets Anthropic reach MCP servers inside a private network. For tunnels, the API refuses both API keys and `ant auth login` logins.

What she needs is a workload identity federation token that carries one of two scopes: `workspace:manage_tunnels` or `org:admin`. Her choice of token also decides where the tunnel lives, because a tunnel belongs to the token's workspace. She should therefore use a token for the workspace in which the client wants the tunnel.